**Files API operations: no charge, with a request cap**

Files API operations are free on the Claude API. That covers uploading a file, downloading one, listing files, getting a file's metadata and deleting a file. These file-related calls are still rate limited, to approximately 500 requests per minute. An organization that needs more throughput can ask for a higher limit by writing to sales@anthropic.com.